**Once Claude finds one of my tools through tool search, does Anthropic run it, or is there some special handling on my side?**

You run it, and nothing special is required. With the Claude API's tool search tool, only the search itself executes on Anthropic's servers. Claude calls the discovered tool with an ordinary `tool_use` block, and the response ends with `stop_reason: "tool_use"`:

```json
{
  "type": "tool_use",
  "id": "toolu_01XYZ789",
  "name": "get_weather",
  "input": {"location": "San Francisco", "unit": "fahrenheit"}
}
```

Execute `get_weather` with that input, then send a `tool_result` for `toolu_01XYZ789` in a user message, just as in standard tool use. The search call's `srvtoolu_...` ID gets no `tool_result`.